A data engineer named Tobias added a handler that reacts when Claude's tool calls fail, but he only cares about shell commands. His script currently runs for everything and exits early after checking which tool was involved.

The filtering belongs in the hook's matcher. In Claude Code, a hook handler runs when its event fires and its matcher matches, and the `PostToolUseFailure` event, which fires after a tool that began executing fails, matches on the tool's name. The accepted values are the ones that `PreToolUse` uses. If Tobias already has a `PreToolUse` hook that targets shell commands through the `Bash` tool name, he can reuse that matcher value on his `PostToolUseFailure` hook. Claude Code then invokes his script for failed `Bash` calls and leaves it idle when another tool fails.